Tomás supports a university's facilities department, where maintenance requests pass through several manual steps. He wanted to build an automated assistant inside Microsoft's tools to handle parts of that workflow, and he asked whether Anthropic's models could run it.

Copilot Studio, Microsoft's tool for creating and customizing enterprise-grade agents, gained that option on September 24, 2025, when Claude Sonnet 4 and Claude Opus 4.1 became available there as model options. With that launch, users could build, orchestrate and manage agents powered by Anthropic models for deep reasoning, workflow automation and flexible agentic tasks. Workflow automation was the use that fit Tomás's project. At launch, agent builders opted in through Microsoft's Frontier Program to try Claude in Copilot Studio, and an organization's admin enabled access to Anthropic models in the Microsoft 365 admin center.